**Sessions and transcripts: export before a Claude Tag removal**

Claude Tag sessions and their transcripts are deleted when their Slack channel is removed, running sessions included. The channel's memory, its routines (scheduled tasks), and the artifacts published from it go too. Since removal can't be undone, export any transcript that must be kept before sending the request. Transcripts name the channel by its agent ID. Removal is available through the Claude Tag API, which is in beta and restricted to Claude Enterprise organizations.